A product engineer at a publishing startup, Hélène, is tidying the list of models that her summarizing tool offers. The tool is written in TypeScript and calls Claude on Google Vertex. She needs to know when her SDK learned about a newer Sonnet model and whether an older Opus entry has been flagged for retirement from use.

Two releases of the Anthropic TypeScript Vertex SDK answer her. Version 0.17.0, dated 2026-06-05, marked Claude Opus 4.1 as deprecated. Version 0.20.0, dated 2026-09-28, added `claude-sonnet-5-5`. Her project sits on 0.18.0, between the two: the deprecation of Claude Opus 4.1 had already happened by that release, while `claude-sonnet-5-5` had not yet been added. Hélène upgrades to 0.20.0, adds `claude-sonnet-5-5` to the list and labels Claude Opus 4.1 as deprecated.